`caption-message` and `caption-status` are two live transcription events in the Zoom Video SDK for Web, described in the Zoom plugin's guide in Anthropic's knowledge-work-plugins repository. `caption-message` fires when transcription text is received, and its payload holds the text, the speaker and the `done` flag, which separates final from interim text. `caption-status` fires when status changes, and its payload holds the language and enabled state.

```javascript
client.on('caption-message', (payload) => {
  const { text, userId, displayName, done } = payload;
});

client.on('caption-status', (payload) => {
  const { autoCaption, language } = payload;
});
```